Before every meeting with a law firm partner, an in-house litigation counsel named Priya copies budget figures out of a chat window into a spreadsheet, then retypes her notes into a document she can bring into the room. The reformatting takes longer than the thinking.

When she runs her outside counsel review in Claude Cowork, adding the Microsoft 365 connector removes that step. With it connected, the variance table, which lists each matter drifting against its budget, lands as an Excel file. The talking points for the relationship partner land as a Word document. Both arrive ready for the partner conversation. Microsoft 365 is one of three suggested connectors for this review, alongside iManage and NetDocuments, which supply the matter and billing data.